**I'm about to create a key for a job that lists every Claude Enterprise group and then each group's members. Groups are org data, so one scope should cover it, right?**

One scope isn't enough, because the Compliance API splits this job across two. Listing groups with `GET /v1/compliance/groups`, or retrieving one with Get Compliance Group, requires `read:compliance_org_data`. Listing the people in a group with `GET /v1/compliance/groups/{group_id}/members` requires `read:compliance_user_data`.

Your job does both steps, so create the Compliance Access Key with both scopes. A key that has only the org-data scope covers the group list but lacks what the member calls require.